**We run one MCP server that relies on sampling, and we're about to start a second one. Should the new server follow the same pattern?**

It shouldn't. Sampling, the Model Context Protocol (MCP) mechanism that lets servers request language model generations via the client, is deprecated as of protocol version `2026-07-28`. The guidance covers both of your servers:

- **The new server** SHOULD NOT adopt Sampling.
- **The existing server** SHOULD migrate to integrating directly with LLM provider APIs.

There is time to plan the move, because the feature remains in the MCP specification for at least twelve months after the release of the `2026-07-28` revision before it is eligible for removal.